Memory was the last of three priorities that Clara Park, an engineer on Sendbird's AI/ML team, listed for Delight.ai's customer support agents. In her interview with Anthropic she claimed that most agents in the market still start every conversation from zero. Her view was that when a customer comes back, the agent should already know their history and what has been resolved. She called this "the shift from a support interaction to a relationship with the brand."